Diego is writing a Puppet job to place his company's Claude Code policy on developer machines. The fleet mixes three operating systems, and he needs the destination for each.

What he is deploying is the endpoint-managed `managed-settings.json` file, the form of Claude Code managed settings that IT pushes directly to devices. Its system paths are:

```
macOS:   /Library/Application Support/ClaudeCode/managed-settings.json
Linux:   /etc/claude-code/managed-settings.json
Windows: C:\Program Files\ClaudeCode\managed-settings.json
```

The directory is spelled `ClaudeCode` on macOS and Windows but `claude-code` on Linux. Diego should protect the file with OS-level permissions so end users cannot modify it.

The file is ignored entirely if the Claude Enterprise organization's server-managed settings, defined in the admin console, deliver any keys. Running `/status` in Claude Code shows which managed source is active.